After years of tuning web caches, Diego is writing his first Model Context Protocol (MCP) server. On a website he would mark some responses as shareable by proxies and others as meant for one user only, and he looks for a way to say the same thing about his server's results.

MCP proposal SEP-2549 (created 2026-04-09, Final) provides the `cacheScope` field, which controls who may cache a response. It mirrors HTTP `Cache-Control: public` versus `Cache-Control: private`, but applies those semantics at the MCP protocol level, as a field in the result. With `cacheScope: "public"`, any client or shared intermediary MAY cache the response and serve it to any user. With `cacheScope: "private"`, only the requesting user's client MAY cache it, and shared caches MUST NOT give it to someone else. Diego treats the current MCP specification as authoritative, because the proposal is kept as a historical record.